**Q: Can someone paste a working curl command for deleting a skill version straight against Anthropic's API? I've got an API key.**

Set `SKILL_ID` to the skill's ID, `VERSION` to the version ID you want removed, and `ANTHROPIC_API_KEY` to your key, then run:

```bash
curl https://api.anthropic.com/v1/skills/$SKILL_ID/versions/$VERSION \
    -X DELETE \
    -H 'anthropic-version: 2026-10-21' \
    -H "Authorization: Bearer $ANTHROPIC_API_KEY"
```

This calls the Claude API's Delete Skill Version endpoint on `api.anthropic.com`. The key travels as a bearer token in the `Authorization` header, and `anthropic-version` is set to `2026-10-21`. On success you get HTTP 200 and a JSON object with `type` equal to `"skill_version_deleted"` and the deleted version's ID in `skill_version_id`.